# Questions and answers: rules to check on an `anthropic_workspace` configuration

The answers below cover the `anthropic_workspace` resource of the Anthropic Terraform provider, which is in public beta.

**Which values can `default_inference_geo` take?**
This field of `data_residency` sets the inference geo applied when a request omits the parameter. It accepts "global" or "us" and defaults to 'global'. Unless `allowed_inference_geos` is `"unrestricted"`, the value has to appear in that list. Deleting the field from the configuration keeps whatever value is current.

**What goes in `external_key_id` for an AWS KMS key on Claude Platform on AWS?**
The key's ARN is the value. The organization's own customer-managed encryption key (CMEK) must be single-Region and located in the Workspace's Region.

**Can the key live in another AWS account?**
It can, but a key outside the Workspace's AWS account is attachable only through an update to an active Workspace.

**When does a key-policy mistake surface on that platform?**
It surfaces on the request that attaches the key, because Claude Platform on AWS validates the key against the Workspace at that point and reports the problem as an error.

**Which value is used for that validation?**
Claude Platform on AWS uses the Workspace's own `compartment_id`, the read-only identifier of its encryption compartment, and has no separate validation value. If the key policy uses the compartment condition, the value must be in the policy before the key is attached. Organizations that are not on Claude Platform on AWS follow the CMEK integration guide, whose key configuration includes a separate value used during key validation.

**How is key material rotated afterwards?**
The underlying key is rotated on the cloud KMS. The write-once `external_key_id` does not change, and a plan that tries to change it fails.